The hybrid group pattern in Claude Enterprise combines department groups for everyday controls with a dedicated group carved out where a risk boundary sits, so each control lands on a group shaped for it. Companies that need a risk boundary typically end up here. Carved-out members must stay out of the broad group, because the union rule, which combines permissions from all of a member's groups, can't take a permission away.